Anthropic's Claude for Open Source program includes the MacCoss Lab at the University of Washington, home of the open source protein analysis software Skyline. The lab's codebase of 700,000+ lines of C# is where a method for onboarding new developers was applied to Claude Code. The person who did that work, Skyline's principal developer, is also a Claude Developer Ambassador: Brendan MacLean.